`scripts/build_daemon.sh` is the standard build transport in Step 4 (Compile) of the Claude Code Migration Kit when denies, the configured bans on expensive operations, are active. The human starts it once, and it reruns the build when the tree changes. Fixer agents consume the numbered output files:

```
migration/build-output-rN.txt
```

The kit's README reports that in one early test a human relayed every build by hand, which it calls "fine for a couple of rounds, not for fifty."